**Two old bugs, and only one blocks the feature**

While building a date-range picker, an agent finds a parsing bug that breaks the picker and a separate typo bug in an unrelated screen. Under Anthropic's scope prompt for Claude Fable 5.1, the parsing bug may be fixed, because the requested behavior cannot work otherwise. The typo bug is left alone and listed as a follow-up in the summary, as a performance concern or unmentioned behavior would be. The picker itself must be finished, since the prompt closes with "implement every behavior the task asks for, completely."